Claude API access through Workload Identity Federation (WIF) can be narrowed to a particular Google Kubernetes Engine cluster or node pool. GKE's Google-signed tokens, when fetched with `format=full`, carry three additional claims: `google.compute_engine.project_id`, `google.compute_engine.zone`, and `google.compute_engine.instance_name`. A Common Expression Language (CEL) expression tests them, for example:

```text
claims.google.compute_engine.project_id == "my-project"
```

That expression goes in the `condition` matcher of the federation rule, the Anthropic resource that matches tokens to a service account.